Ahmed develops on Windows under his company's Team plan. He read that the previous Claude Code release, 2.1.335, fixed Bash problems with long commands, path hints and the working folder, but he was unsure whether those fixes reached his plan. He also wants a way out if splitting commands causes trouble for his scripts.

Claude Code 2.1.336 settles the first question. On Windows, it changed version 2.1.335's long-command, path-hint and working-folder Bash fixes to also apply on Team, Enterprise and API keys. Ahmed's Team plan is therefore covered in 2.1.336, as are colleagues on Enterprise or on API keys. For the second concern, `disableWindowsBashCommandSplit` turns off the command split. If the split gets in the way of his scripts, that is the setting he uses.